A user denied access to a Claude.ai chat shows up in the Claude Compliance API as `claude_chat_access_failed`, while a delete request that fails shows up as `claude_chat_deletion_failed`. Successful actions have their own types in `GET /v1/compliance/activities`. Renaming a chat or changing its model is `claude_chat_updated`, changing conversation settings is `claude_chat_settings_updated`, and changing tags is `claude_chat_tags_updated`. Creating, viewing and deleting a chat are `claude_chat_created`, `claude_chat_viewed` and `claude_chat_deleted`.